A veterinary clinic's front-desk assistant shows a green "calendar connected" badge as soon as its conversation opens, yet some mornings it cannot book a single appointment. The badge is tied to the wrong signal. The assistant runs on Claude Managed Agents (beta) and reaches the calendar through a Model Context Protocol (MCP) server, and creating a session checks neither that this server can be reached nor that its credential works. If the calendar server is down or refuses the token, the session starts anyway and staff can keep chatting with it.

The badge should follow the session's event stream instead. A `session.error` event that names the calendar server in `mcp_server_name` is the sign that booking tools are unavailable. Session creation can still fail for other reasons: a host not allowed under `limited` networking, or an organization that has turned off the MCP connector.